**Q: I run our company's Claude Enterprise account. Members say they can't use skills. Which switch am I missing?**

There are two switches, and both must be on. Skills are the feature that gives Claude specialized knowledge and workflows, and they rely on code execution. Go to Organization settings > Plugins & skills, open the "Policy" tab, and confirm that "Cloud code execution and file creation" (also called "Code execution and file creation") and "Skills" are both enabled.

On Enterprise plans, an owner has to check these settings. On Team plans the same two settings apply, but the feature is enabled by default at the organization level. Once skills are on for the organization, members can toggle on example skills and upload their own in Customize > Skills.